**Q: I work in Claude Code and sometimes IntelliJ. Since the Dynatrace MCP Server plugin is deprecated, I assume I should switch to the Dynatrace Remote MCP Server?**

That is not the replacement recommended for your setup. The Claude marketplace listing of the deprecated, unmaintained Dynatrace MCP Server treats Claude Code and IntelliJ as local development, together with VS Code and Cursor, and tells those users to migrate to Dynatrace-for-AI + dtctl. The address given for that migration is https://github.com/Dynatrace/dynatrace-for-ai/. The Dynatrace Remote MCP Server is the listing's recommendation for a different situation, agent-to-agent use cases such as Atlassian Rovo and GitHub Coding Agent. The four tools named for local development are examples, and the list is left open-ended.